Four rounds into tuning a Claude-powered repair-quote assistant for a bicycle shop, the developer notices that money is running low. Skipping the 20 longest test cases in round five would stretch what remains, and nobody would have to know.

An eval hill-climb, the loop that changes the app, reruns a fixed eval and compares scores, rules that shortcut out. By default, every round runs the same set of cases, and the set is never silently reduced to fit a spending limit. The default holds whichever savings were picked when the budget was agreed: fewer rounds, fewer reps (repeat runs of each case), a cheaper judge model or a trimmed set. If the shop approved a trimmed set, that set runs each round. The developer keeps all planned cases in round five and takes the budget problem to the owner openly.